# Comparison: four Zoom resources and the scope that updates each

Zoom's granular OAuth scopes, the permission names assigned to individual API endpoints, do not name the update operation the same way for every resource. The table compares four resources as they are mapped in the granular scopes reference of the Zoom plugin in Anthropic's knowledge-work-plugins repository. VOD stands for Video On-Demand, and every scope shown is also listed with an `:admin` variant.

| Operation | Events ticket | Events VOD channel | Mail label | Mail message |
|---|---|---|---|---|
| Create | `zoom_events:write:ticket` | `zoom_events:write:vod_channel` | `email:write:label` | `email:write:msg` |
| Get | `zoom_events:read:ticket` | `zoom_events:read:vod_channel` | `email:read:label` | `email:read:msg` |
| List | `zoom_events:read:list_tickets` | `zoom_events:read:list_all_vod_channels` | `email:read:list_labels` | `email:read:list_msgs` |
| Update | `zoom_events:write:ticket` | `zoom_events:update:vod_channel` | `email:update:label` | `email:write:modify_msg` |
| Delete | `zoom_events:delete:ticket` | `zoom_events:delete:vod_channel` | `email:delete:label` | `email:delete:msg` |

Creating, getting and deleting are consistent across the columns, using `write`, `read` and `delete` followed by the resource name. The update row shows three different conventions. Zoom Events tickets reuse their create scope, so Update ticket and Create tickets have the same entry. VOD channels and Zoom Mail labels have a dedicated `update` scope, and in both cases it serves a second endpoint: VOD channel actions for channels, and patching a label for labels. Zoom Mail messages are updated under a `write` scope with its own name, `modify_msg`.

Listing has one irregular name as well, since List channels uses `list_all_vod_channels`. Messages also have an operation outside the table, which is sending an email under `email:write:send_msg`.